**Where fast mode's usage comes from**

Camila is a freelance developer with a Claude subscription. She switched on the quicker setting in Claude Code weeks ago and forgot about it. Now she wants to know what it is charged against, and a new message about credits greets her whenever she starts the program.

That message answers her question. Claude Code 2.1.345, released December 10, 2026, added a notice for subscribers saying that fast mode draws from usage credits. The notice appears in two places: at startup when fast mode is on, and in the `/fast` command.

Seeing it at startup tells Camila that fast mode is on and that it is drawing from her usage credits. She can type `/fast` to read the notice again. The notice was added for subscribers, and it appears from version 2.1.345 onward.